New to a team that builds a bike-share rebalancing agent, a junior developer finds an odd dated string, `context-management-2025-06-27`, attached to its Messages API requests. It looks like leftover clutter, and he is about to delete it.

The string is a beta header. On Claude Platform, beta headers open access to experimental features and new model capabilities before those become part of the standard API.

This particular header is the one required by context editing, which selectively clears content from a growing conversation on the server. The agent uses it to drop outdated dock-availability tool results through the `clear_tool_uses_20250919` strategy. Context editing is in beta on every model and every supported platform, so the header has to stay on requests that use `context_management`.